An in-house lawyer is reviewing a dismissal in a state where his company has one employee, and the legal database turns up almost nothing on last paychecks there. The termination-review skill in Anthropic's employment-legal plugin (claude-for-legal repository) covers this with its "No silent supplement" rule. If the configured legal research tool returns few or no results for a final-pay, PTO, notice or WARN (mass-layoff notice) rule, Claude is told to report what it found and stop. It must not fill the gap from web search or model knowledge without asking. It offers four options: broaden the query, try a different research tool, search the web, or stop and flag for attorney verification. Web results are tagged `[web search — verify]` and should be checked against a primary source before anyone relies on them. The skill's reason: "A lawyer decides whether to accept lower-confidence sources."